**Batch processing on Claude Platform**

Batch processing is a Claude Platform cost lever that takes 50% off for work able to wait up to 24 hours. It counts as a free win, meaning a lever that cuts spend without lowering output quality. The discount does carry one caveat: it is paid for in latency. Batch processing therefore fits jobs whose results are not needed right away, and does not fit requests that need an immediate answer.